Four kinds of data are to be checked in full against original records: the primary endpoint, serious adverse events, eligibility and informed consent. Everything else is checked in a targeted way, for a sample of participants only. The monitor does this by comparing electronic case report form (eCRF) entries to source documents, looking at accuracy, completeness and consistency. Anthropic's clinical-trial-protocol skill (`anthropics/life-sciences`) calls the practice source data verification, or SDV, and specifies 100% SDV for those key data points.